Counting tokens and measuring dollars are separate calls when an organization analyzes its Claude activity. A question about how many tokens were consumed or how many requests were made goes to `GET /v1/organizations/analytics/usage`. A question about spend, expressed in USD, goes to `GET /v1/organizations/analytics/cost`. Together these two endpoints make up the Usage and Cost Analytics API, which is in beta.